**Q: Aren't `/fork` and `/subtask` the same command in Claude Code? My coworker's `/fork` did something different from mine.**

They aren't interchangeable, and what `/fork` does depends on whether agent view is turned off.

* **Agent view on:** `/subtask` followed by a task starts a forked subagent, meaning a subagent that inherits the conversation so far. `/fork` does something else here: it copies the whole session into a new background session.
* **Agent view turned off:** `/subtask` isn't available, and `/fork` takes over the job of starting the forked subagent.

Check whether one of you has agent view turned off, since that would explain getting a forked subagent in one case and a background session in the other.